**Having Claude work in a folder and save the result**

*Can Claude Desktop (version 4, Claude for Government) go through a folder of notes and save a one-page summary there, or does it only answer in chat?*

It can do that if you have folder access, which not everyone does. In version 4 or later, select **Project or folder** under the message box and add your notes folder. Claude asks whether it may change files there; select **Allow**.

Next, describe the outcome, for example a one-page summary saved in that folder. Claude works through the steps on its own, and by default it asks first if it needs another folder. When it finishes, the summary is a file in your folder.